An open-source maintainer keeps switching between his terminal and a browser to file bugs, review contributions and see whether automated builds passed. His `.git` directory has a GitHub remote, which is the signal the claude-automation-recommender skill (Claude Code Setup plugin, anthropics/claude-plugins-official) uses to recommend GitHub MCP. This MCP (Model Context Protocol) server suits GitHub-hosted repositories needing issue or pull request (PR) integration.

The skill recommends it for issue-driven development, PR workflows such as review and merge operations, GitHub Actions for CI/CD pipeline access, and release management with tag and release automation. With it, according to the skill, Claude can create issues, review PRs, check workflow runs and manage releases. For a repository hosted on GitLab, the skill recommends GitLab MCP.